Exit code 1 signals failed linting in the example `code-quality` plugin for Claude Code. It comes with a JSON `systemMessage` reading "Found $ISSUES code quality issues. Please fix before completing.", where `ISSUES` counts the files whose linter failed. The condition for that outcome is:

```bash
[[ $ISSUES -gt 0 ]]
```

With no failures counted, the output is `{"systemMessage": "Code quality checks passed. Ready to commit."}` and the exit code is 0. These two outcomes close `validate-commit.sh`, the hook script in the standard plugin example of the plugin-structure skill in Anthropic's plugin-dev plugin.